**Q: We run the ai-governance-legal policy-monitor sweep every week, so I figure it'll tell us when a new AI regulation affects our policy. Is that covered?**

It isn't. The policy-monitor skill in Anthropic's AI Governance plugin (ai-governance-legal) monitors internal practice drift, not external legal changes. Drift here means your own practice moving ahead of your AI policy, for example when an AI impact assessment approves a new use case or a vendor AI agreement permits data processing that the policy doesn't mention.

Catching incoming regulations is the job of a different skill, `reg-gap-analysis`. A policy-monitor sweep with no gaps therefore says nothing about new regulations.